**"Connection to server failed. You can try again." in Claude Desktop**

"Connection to server failed. You can try again." is a message that **Connect** in Claude Desktop can show for a Claude for Government connector, the link between Claude and an MCP server. Three checks come first:

1. The member's device can reach the server's address.
2. The app registered with the sign-in provider lists the redirect URI.
3. No other program is using the callback port.

Other causes are possible beyond these three.